An engineering manager is drafting instructions for a task in which Claude hands work to several helper agents. Her worry is that the limits she writes for Claude may never reach those helpers.

The dedupe command in the anthropics/claude-code repository, `.claude/commands/dedupe.md`, offers an example to study. Its notes begin with the words "be sure to tell this to your agents, too", so Claude is told to pass the rules to the agents it launches.

The notes set two rules. Claude is to interact with GitHub through `./scripts/gh.sh`, rather than through web fetch or raw `gh`. It is also to use no tools beyond `./scripts/gh.sh` and the comment script, `./scripts/comment-on-duplicates.sh`. As examples of what is excluded, the command names other MCP servers and file edits. Agents handle the checking, summarizing, searching and filtering, which is why the notes concern them as well.